`review-responses/<case_id>.json` is the Amazon S3 path for a Safety Case response file in Enterprise Frontier Safeguards (beta). In Google Cloud Storage the path is `<organization ID>/review-responses/<case_id>.json`. The file tells Anthropic that your team investigated the Safety Case and what it found, and it lets you respond without the Safety Cases API. Name it with the Safety Case's `id`, which starts with `rvc_`, and put that identical ID in the file's `case_id` field.